**Fitting Claude's progress into one line**

Space is tight in a command-line tool that diagnoses failed deployments: there's a single status row. The developer has been chopping Claude's summarized reasoning to its first few words, which often yields fragments that tell the user nothing.

Thinking titles are made for that row. They are short status lines that show users what Claude is working on while it thinks. Anthropic launched them in beta on December 21, 2026, on Claude 4 and later models.

To get them, the tool needs three things:

1. A streaming request.
2. `thinking.display` set to `"titles"`.
3. The `thinking-display-titles-2026-12-01` beta header.

Titles are returned in place of the thinking summary. The developer can delete the truncation code and print each title in the status row, and should revisit any other code that reads the summary from those requests.